The test rules in the Claude Code Migration Kit's `settings.json` apply the logic of its compiler ban to Step 6, the step with the fix loops. Fixer agents work read-only from failure evidence and do not run the tests themselves. Only the build daemon re-runs tests. The test denies are re-activated for these loops after the earlier phases of the migration.